To confirm which request parts will receive a vaulted secret in Claude Managed Agents, read the API's response instead of working it out from what you sent. Create requests apply defaults and update requests merge fields individually, so the outcome can include values that were never in your request. An API create that omitted the setting, for instance, resolves to `true` for both. Every response for an `environment_variable` credential reports the resolved `header` and `body` values in `injection_location`.